**`enforcement_actions` and the deprecated `enforcement_action`**

`enforcement_actions` is an array of typed objects on each case returned by the Claude API's beta List Review Cases endpoint (`GET /v1/compliance/review/cases`). It lists the actions that Anthropic recorded on the case, oldest first, with the types `refusal`, `warning_letter` and `organization_banned`. The similarly named `enforcement_action` is deprecated. It holds a single refusal object, or null when no refusal applied to the case, and it never has another type.

```json
"enforcement_action": {"type": "refusal"},
"enforcement_actions": [{"type": "refusal"}]
```